Leila designs interfaces and runs Claude Code in iTerm2. Both are current enough: iTerm2 3.5 or later and Claude Code v2.1.305 or later. Still, the mod that previews her mockups prints a faint caption where the mockup should be.

The preview is a mod's `Image` element, and iTerm2 adds conditions of its own. There the picture draws only under Claude Code's fullscreen rendering, and it doesn't draw while the environment variable `CLAUDE_CODE_ALT_SCREEN_FULL_REPAINT` is set to `1`. When either condition fails, the element's `alt` text appears in place of the picture.

Leila's fix has two parts. At the Claude Code prompt she runs:

```
/tui fullscreen
```

She also makes sure `CLAUDE_CODE_ALT_SCREEN_FULL_REPAINT` is left unset. If the caption remains, the mod may be passing a path in `source.file`, which shows `alt` text in iTerm2 too.